A product manager mentions the agent on the wrong ticket and presses the button to halt it. In her developer's homemade integration, that click launches a second run.

The bug comes from how Linear delivers Stop: as a `prompted` event whose activity carries `signal: "stop"`. A handler that treats it as an ordinary prompt starts another session.

The Linear × Claude Managed Agents bridge quickstart (`managed-agents/linear` in anthropics/claude-quickstarts) handles it separately. `src/agent.ts` remembers which Claude session is working on each Linear session, sends that session `user.interrupt`, and posts "Stopped." The idle webhook then skips the half-finished text from the interrupted run, so it never lands in the issue. The quickstart's skill.md describes this interrupt as best effort.